The EFS status on a user profile is the gate between creating an end customer's profile and sending their requests with Enterprise Frontier Safeguards (EFS, in beta) on Claude Models on Google Cloud (Google managed). Fetch the profile with the Python SDK, using its `uprof_` ID:

```python
client = anthropic.Anthropic()
profile = client.user_profiles.retrieve(profile_id)
print(profile.programs)
```

Read `programs.efs.status`, spelled `Programs.Efs.Status` in C# and Go. Requests can start at `active`. Look again later at `pending`. A `rejected` value means EFS isn't usable for that end customer.